# How to Write a Decision Memo

The Decision Memo is the exercise in the Delegation and Diligence lesson of Claude Academy's AI Fluency for Creative Work course. You take one real project through the full outer loop and finish with a one-page decision that you can stand behind.

1. **Choose one real project.** The exercise is built for actual work of your own, and a single project is its whole scope.
2. **Begin from no AI.** That is the starting position. Whether you opt in, and how, is settled by the analysis and not assumed at the outset.
3. **Work through Delegation in sequence.** Delegation has three components. Start with Problem Awareness (what problem you are solving), continue to Platform Awareness (understanding the tool), and end with Task Delegation (assigning the work).
4. **Run the Diligence checks.** There are three: Creation Diligence, Transparency Diligence and Deployment Diligence. Their purpose is to help you delegate to AI responsibly.
5. **Write the decision on one page.** State whether AI enters the project and, if it does, in what way.

After the memo is written, the lesson offers two questions for reflection. The first asks whether you could defend a Delegation call if a peer challenged it. The second asks which Diligence check you found yourself wanting to skip, and what that impulse tells you.

Since the exercise starts from no AI, a memo that concludes against using it is a possible outcome. The lesson lists knowing when to delegate and when not to among its goals.